For a team standup, a marketing update can be kept to three headline metrics with week-over-week change, one or two data-backed bullets on what worked, one or two data-backed bullets on what needs attention, and three to five action items naming the week's priorities. That four-part layout is the weekly marketing report template defined by the `/performance-report` skill in Anthropic's marketing plugin, kept in the anthropics/knowledge-work-plugins GitHub repository.